Copying `true` straight across is the mistake to avoid when an allowlist migrates off `mcp-client-2025-04-04`, the deprecated version of Claude's beta MCP connector for Model Context Protocol (MCP) servers. The old server definition could say:

```json
"tool_configuration": {"enabled": true, "allowed_tools": ["tool1", "tool2"]}
```

The new `mcp_toolset` entry in the Messages API `tools` array starts from everything off and turns on the two named tools:

```json
"default_config": {"enabled": false},
"configs": {"tool1": {"enabled": true}, "tool2": {"enabled": true}}
```

This pair of fields is the replacement for `tool_configuration.allowed_tools`.